Plaid Developer Tools, according to its listing in the Claude marketplace on claude.com, "Enables developers to build agents that fetch Plaid Link conversion insights, usage metrics, and Item diagnostics using the Anthropic API." The description names developers as the users, agents as what they build, and the Anthropic API as the means. It also names three kinds of data that the agents retrieve: conversion insights for Plaid Link, usage metrics and diagnostics for Items.